For Claude Sonnet 5.6, review any rules against lists before sending a prompt. This model follows formatting instructions very closely. A strict anti-Markdown prompt, such as an `<avoid_excessive_markdown_and_bullet_points>` block that restricts ordered and unordered lists, can suppress structure that the content needs, depending on the model. If you want lists in the output of Claude Sonnet 5.6, take the rules against them out of the prompt.